Turning an existing post into a LinkedIn ad, building a LinkedIn Ads company list audience, or setting up a TikTok Ads campaign with its ad groups and ads can be done from Claude, Windsor.ai says in its marketplace listing. The list for Meta Ads is longer: campaigns, ad sets, ads, lead forms, and website, lookalike and customer list audiences. All of these creation abilities belong to the plugin Windsor.ai for Social Ads.